`external_key_not_found`, an HTTP 400 error in the Claude API beta reference, says that the organization has no active External Key with the ID that was given. The error message names the field involved. In the `details` field, a `BetaExternalKeyNotFoundErrorDetails` object repeats the code:

```json
{"error_code": "external_key_not_found"}
```